Users who watch a Claude Sonnet 5.6 agent work through a repository want to hear from it regularly. The developer begins by writing into the system prompt when notes should come, such as ahead of the first tool call and again at the finish. Should a turn still pass without a note, the app keeps a count of tool-calling steps that were silent and prompts Claude with a turn-scoped system message. The notes obtained this way are progress updates, shown through a Messages API beta.